An existing project can still look missing to the Claude Compliance API. Some projects in the new projects experience are not returned by the API, so a request for one can fail even though the project remains. The failure takes the same form as for a deleted or nonexistent ID: the project-not-found 404, with type `not_found_error`.